**Q: I've been building with Pydantic AI for a while now, and I assumed the Pydantic AI plugin in the Claude marketplace only covers basic single-agent setups. Is that right?**

No, the stated scope is wider than that. According to its listing in the Claude marketplace on claude.com, the Pydantic AI plugin covers five areas: agents, tools, structured output, streaming and multi-agent apps. The last item means applications with more than one agent are explicitly included. For these areas the listing names three kinds of material: up-to-date patterns, decision trees and common gotchas, meaning the frequent pitfalls that trip people up. In the listing's exact words, the plugin offers "Up-to-date patterns, decision trees, and common gotchas for agents, tools, structured output, streaming, and multi-agent apps."